Get Workspace Member is an endpoint of the Claude API that looks up one member of a Workspace. It is listed among the beta organization endpoints of the API reference. The request uses the HTTP GET method, and its path names both the Workspace and the User whose membership is wanted:

```
GET /v1/organizations/workspaces/{workspace_id}/members/{user_id}
```

One call to this path covers exactly one User in exactly one Workspace.